SOCKS proxies are skipped by the sandboxed shell of Claude Desktop on 3P on macOS and Windows. The sandboxed shell is the isolated environment where a task's commands run. When a PAC (proxy auto-configuration) script returns only SOCKS proxies for a host, commands connect to that host directly. When the OS proxy settings name only a SOCKS proxy, commands connect directly to every host. To fix this, have the script return a `PROXY` or `HTTPS` entry for each host that must be proxied, or pin a proxy from managed configuration.